The progress tab in Claude Cowork is where Claude lays out what it is going to do when it starts a task. The user should skim this plan once it has been made and consider three questions: does the plan make sense, are the steps in the right order, and is Claude using the right sources? If any answer is no, the user redirects Claude as necessary.